**Q: Can I hand my Code Mode session off to the Desktop app, or `/fork` it so a copy keeps working in the background?**

Neither is possible. Code Mode is the experimental Claude Code feature in which Claude writes JavaScript that makes its tool calls, and it restricts moving a session in three ways. You can't move the session to the Desktop app, you can't turn it into a background session, and `/fork` can't start a background copy of it. Code Mode needs an interactive `claude` session in a terminal. If you expect to move the work to the Desktop app or the background later, consider these limits before turning Code Mode on.